**Scheduled tasks in Chat (Claude Desktop on 3P)**

Scheduled tasks are available to Claude in a Chat conversation depending on the app version. Before Claude Desktop 20.24353.0 on third-party (3P), Claude in Chat can't create them, run them, or list the ones that exist. In Claude Desktop 20.24353.0 or later, Claude can list scheduled tasks, and it can create, change, run, and delete them if the user approves each step.